`option.WithAuthToken` can be passed on an individual request in the Anthropic Go SDK v2 (Claude API version `2026-10-21`), where it replaces the client's credential for that request. It no longer needs `option.WithHeaderDel("X-Api-Key")` next to it. The other credential options (`option.WithAPIKey`, `option.WithConfig`, `option.WithProfile`, `option.WithFederationTokenProvider`) replace in the same manner.

```go
client.Messages.New(ctx, params, option.WithAuthToken(token))
```